**Q: How do I delete my Claude account? I'm on the free plan and can't find the button anywhere.**

The option lives in Settings. For a consumer Claude account (Claude Free, Pro or Max, including accounts on those plans that use Claude Code), do this:

1. Log in to Claude.
2. Click your initials or name in the lower left corner.
3. Select "Settings."
4. On the Settings page, select "Account."
5. Click "Delete Account" and follow the prompts.

On Claude Free, there is no subscription to deal with first. Pro and Max users have an extra step: they must cancel the subscription and let it lapse before deleting. Whichever plan you have, deletion is permanent, and your saved chats will no longer be accessible afterward.